**Briefing: secrets in an MCPB server**

MCPB is the bundle format produced by the `build-mcpb` skill in Anthropic's `mcp-server-dev` plugin, which packages a local stdio MCP server together with its runtime. The skill's `local-security.md` reference sets out how such a server should receive, store and avoid leaking secrets.

*Delivery.* A config value declared with `sensitive: true` in the manifest's `user_config` is stored by the host in the operating system's keychain. The server receives it as an environment variable.

*Storage.* Plaintext files are never an acceptable place for secrets. A developer for whom the host's keychain integration falls short should use a keychain library directly: `keytar` on Node, `keyring` in Python.

*Exposure.* Config secrets belong neither in logs nor in tool results. Whatever a tool returns becomes part of the chat transcript, which makes it visible to the user and to any log export. The reference's instruction is "Redact before returning."

*Responsibility.* These habits fall to the developer because an MCPB server process runs with all of the user's privileges, able to read any file the user can, launch any process and hit any network endpoint. The reference describes the server's own tool handlers as the only defense.

*Verification.* The reference's checklist for shipping includes the line "Secrets never logged or returned in tool results". It sits beside five other items: a containment check on every path parameter, `execFile` or array argv in place of `exec()` and `shell=True`, write and delete tools split from read tools with their annotations set, size caps, and testing with adversarial inputs.